`WithOptions` is a method in the Anthropic C# SDK that can be called on any client or service. It lets code temporarily use a modified configuration for Claude API calls, such as another base URL or timeout. The existing connection and thread pools are reused. The client or service that `WithOptions` was called on keeps its original settings, since the method has no effect on it.